Reading pages, clicking, typing and filling in forms on a site someone works in are tasks that a person can direct Claude to carry out from the desktop app. For organizations whose model inference goes through a provider they configure, the feature that makes this possible is the built-in browser in Claude Desktop on third-party (3P). It became available according to a Sep 17, 2026 changelog entry and stays off until an admin enables it.